**Sealed Safety Data vs. Transcript: difference?**

They differ in contents and in who can read them. Both terms come up with Enterprise Frontier Safeguards (EFS, in beta).

Sealed Safety Data holds prompts, responses, and model reasoning, all encrypted in Anthropic's format. Owning the bucket doesn't unlock it: your team can't read Sealed Safety Data even when it is written to storage in your own cloud account.

A Transcript is the version meant for people. It is a readable copy of a prompt and its response, provided so that your team can read it. When a reviewer at your company needs to see what was asked and answered, the Transcript is the thing to open.